**`PreToolUse` hook failures on Windows without Git for Windows (breaking, 3P)**

In Claude Desktop v2.42304.0 (2026-10-15), third-party (3P) deployments got a breaking change: on Windows computers lacking Git for Windows, a failed `PreToolUse` hook setting none of `shell`, `args`, or `onFailure` began blocking the tool call. Such hooks run in PowerShell there, where Bash commands can fail, so a hook matching every tool can block every call. Plugin hooks and hooks in `managed-settings.json` or the Windows policy registry value were included. The fix: install Git for Windows in its default location, then quit and reopen Claude, or put the program in `command` and arguments in `args`. To keep blocking on failure, add:

```json
"onFailure": "block"
```